A test lead at a game studio faces hundreds of automated results every day. He suspects that the recent failures come from one browser in one environment, and he wants to know how finely he can slice the results when he asks an AI agent.

The testdino-runs skill, part of the TestDino plugin in anthropics/claude-plugins-community, lists nine common filters taken from the TestDino docs:

- branch
- time interval
- author
- commit
- environment
- status
- browser
- error category
- tags

Browser and environment are both there, along with status for picking out failures and time interval for limiting the period. The skill calls these filters common and attributes them to the docs. Since he has no exact run ID or counter in hand, the skill tells Claude to begin with the `list_testruns` tool.